The 10x Genomics Cloud extension for Claude lets users launch, monitor and manage single-cell analysis pipelines directly through conversation. Its listing in the Claude plugin marketplace names those three actions together: starting a pipeline, watching it, and managing it. The extension makes this possible by enabling Claude to interact with the 10x Genomics Cloud platform.